Sam handles technology for a small rural district where teachers already use an AI assistant other than Claude. A teacher wants to take AI Fluency for pK-12 Train the Trainer on Claude Academy and asks Sam whether she needs a Claude account set up first, or whether she can skip tools entirely and just read along.

Sam can tell her that the course recommends learners have access to an AI tool for hands-on practice, so she should have one available. It does not have to be a particular product. The examples in the course use Claude.ai, but any AI tool will work. She can follow the Claude.ai examples and practice in the assistant her district already provides, and Sam has nothing new to set up for her.